**What would I actually do with a token count before sending a request?**

*I get that the Claude API can tell me how many tokens a message has ahead of time. I'm just not sure when that's worth the extra call.*

Two limits make it useful. The first is the model's context window: the `input_tokens` figure from the token counting endpoint (`messages/count_tokens`) helps you keep a prompt small enough to fit. The second is rate limits. Checking the size before you send helps you stay within what your usage tier permits. For example, an app with a growing chat history could count it first and shorten it if the number is too high. The figure is an estimate, and actual input tokens can differ by a small amount.